**Q: What will I see when `/wrap-up` runs after building an agent with launch-your-agent?**

The `/wrap-up` skill in Anthropic's anthropics/launch-your-agent repository is designed as a celebratory close. It congratulates you on shipping a managed agent and reopens the overview page. Next it shows a recap table of your Claude Managed Agents primitives, including live IDs, along with the run log. It ends by offering 1–2 extensions tailored to your use case.

A hygiene sweep runs quietly, fixing issues silently and surfacing only what you must act on. You get no cost notes unless you ask. The dashboard and recap always show the full model slug, for example `claude-opus-5-5`, and never just "Opus-class".